**Relative paths to plugin scripts**

A relative path to a plugin script is one of the mistakes that plugin-dev's command-development skill warns against in Claude Code plugin commands. Its examples mark `./scripts/analyze.js` as wrong and give the version that starts from `${CLAUDE_PLUGIN_ROOT}`, the environment variable providing a portable path to the plugin, as correct:

```markdown
# Wrong
!`node ./scripts/analyze.js`

# Correct
!`node ${CLAUDE_PLUGIN_ROOT}/scripts/analyze.js`
```

Both lines use the bash-execution syntax and differ only in how the script is located.